An engineer building a warehouse inventory agent must choose a model on Amazon Bedrock (bedrock-runtime). The agent has to receive new operator instructions mid-shift without its long prompt being reprocessed from the top. Her shortlist has Claude Mythos 5 and Claude Mythos 5.1.

The feature she needs is the mid-conversation system message: a `role: "system"` entry appended to `messages` in the Messages API, which leaves the cached prefix unchanged. On Amazon Bedrock (bedrock-runtime), through InvokeModel and not Converse, it is supported on:

- Claude Fable 5.2, Claude Fable 5.1 and Claude Fable 5
- Claude Mythos 5.2 and Claude Mythos 5.1
- Claude Opus 5.6, Claude Opus 5.5, Claude Opus 5 and Claude Opus 4.8
- Claude Sonnet 5.6 and Claude Sonnet 5.5
- Claude Haiku 5.5

Claude Mythos 5 is missing from that list, so Claude Mythos 5.1 is the workable choice of her two.